**Q: Can I create one long-lasting Zoom Video SDK token inside my Unity client and keep reusing it?**

That goes against the Zoom Plugin's guidance on both points. The partner-built Claude plugin, found in anthropics/knowledge-work-plugins, lists `VIDEO_SDK_TOKEN` under runtime-only values in its Video SDK Unity reference and says it "should be short-lived and backend-generated."

The token should therefore have a brief lifetime, and the backend should create it, not the Unity client. Two other variables in the reference fit this arrangement. `ZOOM_VIDEO_SDK_SECRET`, the token signing secret, is server only, and `VIDEO_SDK_TOKEN_ENDPOINT` holds the URL from which the Unity app fetches its token.